**Why some connector tools in Claude ask for confirmation**

A person using an MCP connector in Claude may see one tool run without a prompt while another asks for approval first. Three things can affect whether that happens: the user's own settings, the organization's settings, and the permission setting of the conversation. Claude can also draw on how the connector's author annotated each tool. A tool carrying `readOnlyHint: true` can skip per-call confirmation, while one carrying `destructiveHint: true`, which signals that it changes or deletes data, can require confirmation.